**The six service tier strings in organization analytics**

Six strings are defined for service tiers in the beta organization Analytics API of the Claude API. Besides `"standard"` and `"batch"`, the list has `"priority"` and `"priority_on_demand"`, plus `"flex"` and `"flex_discount"`. All are lowercase, and the multiword ones use underscores. The type that defines this set of six is `BetaAnalyticsServiceTier`.